**Counts, named cases and measured scores in eval set feedback**

Counts, named cases and measured scores are the forms that comments on an eval's input set should take when building an eval for a Claude-powered app. "Twelve of the 45 inputs carry the same tag" is a count. "Cases 3 and 28 are near duplicates" names cases. A score obtained by running something is a measurement. A verdict such as "looks reasonable" is none of these and is not offered as an assessment of the set.